**How do I initialize the Zoom Contact Center SDK on Android?**

According to the Android reference map in the Zoom plugin, a partner-built Claude plugin in the GitHub repository anthropics/knowledge-work-plugins, SDK initialization and context are handled by two methods on the core type `ZoomCCInterface`:

```
ZoomCCInterface.init(...)
ZoomCCInterface.setContext(...)
```

The map groups both under "SDK init/context" and writes their arguments only as `...`. Its primary reference for the Zoom Contact Center Android SDK is https://marketplacefront.zoom.us/sdk/contact/android/index.html. A second method with a similar name, `init(item)`, appears in the same map under the service lifecycle group, separately from `ZoomCCInterface.init(...)`.